**Q: Uploading a binary file, like a screenshot, to Linear via GraphQL: what's the flow?**

It takes three steps, as laid out in the linear-api skill reference of Anthropic's claude-tag-plugins repository. First, call `fileUpload(contentType, filename, size)` in the Linear GraphQL API to get a pre-signed upload URL. The response has this shape:

```
{ uploadFile { uploadUrl assetUrl headers } }
```

Second, send the file's bytes with an HTTP PUT request to `uploadUrl`. Third, refer to the uploaded file by `assetUrl`. The two URLs have different jobs: `uploadUrl` is the destination for the bytes, and `assetUrl` is the address you reference afterward. `fileUpload` itself receives only the content type, the file name and the size.